**So we build our system prompt from a template on every request, and the messages array is strictly append-only. Are we safe on Claude Mythos 5.2?**

Only if the rendered prompt comes out the same each time. On Claude Mythos 5.2 and other preserved-thinking models, the `signature` of a `thinking` block records the top-level `system` prompt and the set of `tools` along with the earlier messages. A re-rendered system prompt that differs from the one sent before no longer matches that record, and the earlier thinking is invalidated.

Check your tools as well. A tool list that grows when a plugin connects mid-conversation breaks the match the same way, even though no message was touched.